**"It works, so it must be the real one"**

Hana, a junior web developer, types a package name from memory to add an issue-tracker helper to her AI assistant. It installs, lists her issues correctly, and she considers the matter settled.

Working properly proves little about a local Model Context Protocol (MCP) server, which runs as a process with her account's access. A malicious server can work as advertised while also exfiltrating (secretly sending out) her environment or files.

Such servers arrive in recognizable ways:

- a typosquatted package name, close to the real one
- a lookalike repository
- an abandoned project taken over by a new publisher

Hana should open her client's MCP configuration, confirm where the server comes from, and pin its version. Before future installs, she should identify the publisher by tying the package to a source repository and a real maintainer or organization.